Code reviews at a small agency keep filling up with comments about spacing and lint errors. The team lead, whose repository has a JavaScript front end and a Python service, wants that cleanup to happen as Claude Code edits files.

Hooks are commands that run automatically in response to Claude Code events. With the claude-code-setup plugin she can ask:

```
"what hooks should I use?"
```

The plugin's claude-automation-recommender skill matches configuration files to hooks through a detection-to-recommendation quick reference. A Prettier config, such as `.prettierrc`, points to an auto-format hook on Edit/Write. An ESLint config, such as `eslint.config.js`, points to an auto-lint hook on Edit/Write. A Ruff or Black config, such as `ruff.toml`, points to a hook that auto-formats Python. These are PostToolUse hooks. The skill is read-only: it recommends the top 1-2 automations in each category and doesn't modify files.